Kwame removed the standard Claude package from a test laptop at a logistics company and saw no error. His instinct is to install the new one straight away, or, if traces remain, to have everyone sign out and clear them.

When replacing the standard Claude Desktop on third-party (3P) package with the same-version offline package on Windows, the removal needs verifying first:

```powershell
Get-AppxPackage -AllUsers -Name Claude
```

If the list comes back empty, Kwame provisions the offline package right away. If a package still shows up, he stops there: he does not provision the offline package, he does not have users sign out, and he contacts his Anthropic representative. Sign-ins, sign-outs and restarts all stay off limits until provisioning succeeds, since Windows can delete each user's `Claude_pzs8sxrjxfjjc` folder in that time.